**Decision guide: per-message effort on AWS**

Three AWS offerings support per-message effort, the Messages API beta in which a `role: "system"` message with `output_config.effort` changes effort mid-conversation. Each offering has its own model list, so the model you need often settles the platform.

| Offering | Supported models (all beta) |
| --- | --- |
| Amazon Bedrock | Claude Fable 5.1, Mythos 5.1, Opus 5.5 |
| Amazon Bedrock (`bedrock-runtime`) | Claude Fable 5.2, Mythos 5.2, Fable 5.1, Opus 5.6, Opus 5.5, Sonnet 5.6 |
| Claude Platform on AWS | Claude Fable 5.2, Fable 5.1, Opus 5.6, Opus 5.5, Opus 5, Sonnet 5.6, Sonnet 5.5, Haiku 5.5 |

**If you need a Mythos model,** Claude Platform on AWS is out, since it lists neither version. Claude Mythos 5.1 points to Amazon Bedrock, and Claude Mythos 5.2 points to `bedrock-runtime`.

**If you need Claude Opus 5, Sonnet 5.5 or Haiku 5.5,** choose Claude Platform on AWS. Both Bedrock listings omit these three, even though the Claude API supports the feature on each of them.

**If you need Claude Fable 5.2, Opus 5.6 or Sonnet 5.6,** either `bedrock-runtime` or Claude Platform on AWS works. The other Amazon Bedrock listing has none of them.

**If you want to move between the two Bedrock listings,** stay with Claude Fable 5.1 or Claude Opus 5.5. These two form the whole overlap, and Claude Platform on AWS supports both of them too.